`tunnel-setup` is the Secret that holds the setup token on a Helm install of a Claude Enterprise MCP tunnel. It is recreated when a wrong domain or ID is being corrected, setup created the certificate authority, and an Owner has supplied a token for the correct tunnel. Paste the token at the prompt:

```bash
kubectl -n mcp-tunnel delete secret tunnel-setup --ignore-not-found
(
  printf 'Setup token: '; read -rs TOKEN; echo
  [ -n "$TOKEN" ] && printf %s "$TOKEN" |
    kubectl -n mcp-tunnel create secret generic tunnel-setup \
      --from-file=setup-token=/dev/stdin
)
```

Success prints `secret/tunnel-setup created`. Use the install's own name if it isn't `mcp-tunnel`.